Product manager Lucía shows customer comments in a Claude Code terminal panel and has been prefixing every line with a pipe character so that each comment looks like a citation.

Because her panel comes from a Claude Code mod, a plugin whose `ui.render` hook returns a tree of elements, she can wrap each comment in a `Box` and set its `borderStyle` prop instead:

```js
borderStyle: 'quote'
```

In the terminal, `'quote'` draws a bar, `▎`, down the left side and leaves blank cells on the other three sides. Three other unusual styles may suit the rest of her panel. `'classic'` uses the ASCII characters `+`, `-`, and `|`, with the top edge `+--+`. `'arrow'` draws arrows that point into the `Box`, and `'dashed'` draws dashed lines with blank corners. A name outside the recognized set produces no border.